**Q: What does Claude read before it starts a chart with `/claim-chart`?**

The `/claim-chart` skill, part of the litigation-legal plugin in Anthropic's claude-for-legal GitHub repository, tells Claude to load context before it charts anything. The first file is the practice profile at `~/.claude/plugins/config/claude-for-legal/litigation-legal/CLAUDE.md`. It supplies the user's role, the work-product header, the decision posture, where documents are stored, and case-theory scaffolding. The second file is the active matter's `matter.md`, which holds the claims, defenses, side, jurisdiction, phase and theory of that particular case. One file describes the practice as a whole, and the other describes the dispute being charted.